**Q: What should the payload look like when I call a finetuned Claude model on Amazon Bedrock? I was going to pass a Python dict containing only my messages.**

The example in the August 2024 Claude Cookbook tutorial on finetuning Claude 3 Haiku differs in two ways. Its body is a JSON string built with `json.dumps`, and it carries four fields: `anthropic_version`, `max_tokens`, `system` and `messages`.

```python
import json

body = json.dumps(
    {
        "anthropic_version": "bedrock-2023-05-31",
        "max_tokens": 1000,
        "system": "JSON Mode: Enabled",
        "messages": [
            {
                "role": "user",
                "content": [{"type": "text", "text": "What is a large language model?"}],
            }
        ],
    }
)
```

The user message's `content` is a list holding one text block. This string becomes the `body` argument of `invoke_model` on the `boto3` `bedrock-runtime` client, once the model is hosted with Provisioned Throughput.